**My understanding is that vendored libraries and generated code stay out of the dependency map in the Claude Code Migration Kit. Correct?**

Correct. The kit's dependency-map prompt limits the map to in-repo files. Third-party, vendored and generated code count neither as edges in the map nor as misses when the map is checked. The prompt sets a few other conditions on the script that builds the map. Claude is to trial it on five files and check the output by hand before running it on everything. The script has to stay fast, because it will be re-run constantly. Finally, the script gets committed, and the map is written to a known path.